**Q: Someone told me Triple Whale's AI agents cut reporting time by 50% for every customer. Is that right?**

A: No, that mixes up two numbers and overstates who they apply to. According to Anthropic's case study on Triple Whale, the reduction in reporting time was over 70%. The 50% figure belongs to a different result: increases upwards of 50% in north star KPIs, the headline performance indicators a brand uses to judge its growth. Both outcomes are reported for early customers whom Triple Whale's Claude-powered agents helped, and the case study does not claim them for every brand using the platform.